An engineering director, Vikram Yeo, has to explain to his department how automated code review can give the same verdict every time when AI is involved. He looks at how SonarSource describes the analysis behind its SonarQube plugin for Claude. According to SonarSource's marketplace listing, SonarQube uses multi-layered analysis that is built on deterministic verification and complemented by AI-powered capabilities. Deterministic verification is the foundation, and the AI-powered features are an addition to it. SonarSource says this arrangement is what allows Sonar to enforce organizational standards "consistently, repeatedly, and automatically." Vikram can pass on that description to his teams, making clear that it is SonarSource's own account of how its analysis is structured.